Marcus runs technology for a nonprofit and is using the Claude Agent SDK to build an assistant that advises on fundraising strategy. Nothing about the job involves code, and he wants the agent's base instructions to stop centering on programming work.

Output styles address this directly. An output style is a markdown file in `.claude/output-styles/` that defines how the agent writes, and it does more than adjust tone: it modifies the system prompt that Claude Code has underneath. The parts of that prompt focused on software engineering are left out, which gives Marcus more control for a use case beyond software engineering.

He creates a style file whose frontmatter `name` exactly matches the file name, selects it through the `settings` parameter of `ClaudeAgentOptions`, and includes `setting_sources=["project"]`, which is required for the definition to load.